The developers of an invoice-processing agent on Claude Haiku 5.5 want to see both ways an altered history can go wrong: lost reasoning and a rejected request.

Claude Haiku 5.5 has preserved thinking, where the Claude API checks each `thinking` block against the conversation that preceded it. The self-test of the probe script `drop_block_probe.py` replays a block after editing the first user message, and it can be run in two modes:

```text
python3 shared/preserved-thinking-migration/drop_block_probe.py --self-test --model <the target model id> --yes
python3 shared/preserved-thinking-migration/drop_block_probe.py --self-test --model <the target model id> --yes --mode error
```

The placeholder is replaced with the id of the model the agent runs. With the first command, the edited replay should report a dropped thinking block. With `--mode error` added, it should return a 400 instead. Both modes send the `thinking-binding-controls-2026-08-01` beta.